### Do I have to drop down to `client.Post` for one extra body field?

**Question:** I've shipped with typed clients for years, and my reflex is to hand-roll the request when a field is missing from the types. Is that necessary with the Anthropic Go SDK?

**Answer:** No, you can keep the typed call. The SDK has two ways to put an undocumented field into a JSON request body. One is the request option `option.WithJSONSet()`, passed on the call:

```go
option.WithJSONSet("some.json.path", map[string]string{"my": "object"})
```

The other is the `SetExtraFields` method, which you call on the params struct itself. Both target the body; an undocumented query-string parameter goes through `option.WithQuery()`. `client.Post`, `client.Get` and the other HTTP verb methods are there for undocumented endpoints.